**`claude --debug` and output style frontmatter errors**

`claude --debug` shows the parse error when the YAML frontmatter of a Claude Code output style file can't be parsed. Such a file isn't rejected: Claude Code still loads the style, lists it under its file name, and leaves all of its fields unset. A typo in a field name is a different case. Claude Code ignores the misspelled field and raises no error, so the spelling has to be checked against `name`, `description`, `keep-coding-instructions`, and `force-for-plugin`.

```bash
claude --debug
```